**Question:** Last I heard, Google login just doesn't work for SSH sessions in Claude Desktop on 3P with Google Cloud's Agent Platform. Still true?

**Answer:** Only before Claude Desktop 20.12914.0, where in-app Google sign-in is refused. In 20.12914.0 or later, SSH remote sessions in Claude Desktop on third-party (3P) support in-app Google sign-in, a credentials file, or gcloud sign-in for Google Cloud's Agent Platform, provided the host runs Linux or macOS and the user has signed in on the host. Those three kinds are refused on a Windows host. A credentials file that isn't below the user's home directory on the device is refused as well. In-app Workforce Identity sign-in and a credential helper also work on a remote host.